**Why a scheduled run published an artifact without a prompt**

If a cloud scheduled task in Claude Code published an artifact with no approval from you, one explanation is that a classifier model allowed the publish. That behavior belongs to auto mode. Nobody else can open the new page until you share it, because it begins as private. A prompt can still come first, for example when an ask rule matches the publish. The conditions that govern artifacts in Accept edits mode play no part in an auto mode run. Cloud scheduled tasks, previously called routines, are a research preview feature.